**Worked Example: From "Which Is Better?" to a Shareable List With Gadget Flow**

Suppose a shopper has added the Gadget Flow plugin to Claude. The plugin supplies a connector called Gadgetflow, whose job is to connect to thegadgetflow.com, along with four skills, or named capabilities: find-gadgets, filter-gadgets, compare-gadgets and share-gadgets. This example uses the last two.

*First request.* The shopper has three Gadget Flow products in mind and asks, "Which is better?" That wording matches the intended use of compare-gadgets, which also covers a plain request to compare gadgets and a question in the form "X vs Y". Three products fall within the skill's range, since it handles between two and five at a time. The side-by-side comparison covers five points: price, availability, brand, site score and specifications. A single product would be below the stated range, and six would be above it.

*Second request.* After reading the result, the shopper says, "Send this to my sister." A request to share, send or forward is what share-gadgets is meant for. The skill takes Gadget Flow products, a comparison or a blog guide and turns the material into a short list with Gadget Flow links. Here the material is the three-product comparison.

*Result.* What share-gadgets produces is a list that a person can copy and share with someone else. In this case the shopper copies the list of links and passes it on to the sister.